**Q: Before I clone the CopilotKit finance assistant from claude-quickstarts, what tooling does it expect? I assume I have to export an API key, since I normally just use a CLI login.**

Exporting a key is not the only option. The quickstart needs Anthropic API credentials with the Managed Agents beta, and these can be either `ANTHROPIC_API_KEY` exported in your shell or a profile created by `ant auth login`. Both the SDK and the CLI find either one on their own.

You also need Node 22 or newer and the `ant` CLI at version 2.0 or later, which is the tool that provisions the agent. It installs with:

```sh
brew install anthropics/tap/ant
```